Roughly 273,000 students answered a study question in a single month, April 2026, and across the past year the total reached 220 million quiz questions, or about 600,000 daily. Each of those questions was drawn from the notes of a student. Summaries known as Smart Notes drew over 1 million views in that year. Anthropic's Notability customer story reports these figures for Notability Learn, the Claude-powered study feature of the Notability note-taking app.